A folder with square brackets in its name can be listed literally in Anthropic Sandbox Runtime (srt) filesystem settings on Windows, provided the entry contains no `*` or `?`. In an entry that is a pattern, the brackets form a character class, the same as on other platforms, and srt additionally expands the pattern beneath a folder whose name contains them. These are the rules for `[` and `]`.